**What `diagnostics: null` establishes**

`diagnostics: null` is a result of cache diagnostics, the opt-in comparison of consecutive requests that the Claude API runs server-side on platforms that support it. Its meaning is narrow: nothing diverged before the last `cache_control` breakpoint. It makes no statement that the prompt cache was actually read. To confirm a hit, look at `cache_read_input_tokens` in the response's `usage` object, which counts the tokens served from cache.